**Q: How do I know when something deserves to be a Claude Code skill? I keep pasting the same release steps into the prompt and wonder whether that counts.**

It counts. The rule of thumb is simple: once you've typed the same multi-step instruction twice, make it a skill. A skill is a folder with a `SKILL.md` file containing a name, a description that triggers it, and the procedure, so your release steps become that procedure.

Any procedure your team repeats fits the same shape. A release checklist is one example, and so are a migration recipe and a pre-PR check. Conventions that apply all the time, like naming rules, are different and go in `CLAUDE.md`.